An indie game studio keeps typing "split this up among helpers" whenever it asks its agent to examine the physics code. The lead developer wants thorough, parallel investigation to happen without asking.

Claude Platform's orchestration mode example provides standing consent for that. The description of its Workflow tool, which runs subtasks as parallel subagents, says that while the mode is on, the model should run a workflow for every substantive task without asking first. A mid-conversation system message announces the mode, so the model and platform must support such messages.

The Python example uses `claude-opus-5-6` at `xhigh` effort. With the mode on, expect that model to look around with a few bash commands, call the Workflow tool unprompted, and then combine the subagent reports into one final answer. Delegation multiplies token usage, so the studio should reserve it for work that justifies the cost.